`claude mcp serve` starts Claude Code as an MCP (Model Context Protocol) server over stdio, so that other applications can connect to it:

```bash
# Start Claude as a stdio MCP server
claude mcp serve
```

The process stays running in your terminal while it waits for a client on stdin and stdout. Be aware that it exposes only Claude Code's tools to the client. Asking the user to confirm individual tool calls is the client's job, and the client has to implement it.